An operations analyst is reviewing a company-wide search tool before recommending it to her department. She wants to know what happens between typing a question and reading the answer.

In Anthropic's enterprise-search plugin, the `search` skill lays out a numbered workflow for Claude. Its first six steps are:

1. Check available sources, to see which tools are connected.
2. Parse the user's query.
3. Decompose it into sub-queries, one targeted search per source.
4. Execute the searches in parallel.
5. Rank and deduplicate the results.
6. Present unified results.

Each step feeds the next. The list of connected tools determines which sub-queries get written, the parsed query supplies their content, and the ranked, deduplicated results become a synthesized answer instead of a raw list.